Every month, Luis, who owns an auto body shop, receives paint invoices, parts statements and the occasional large receipt. He wants them entered into his books without anyone paying a vendor behind his back.

In Anthropic's Small Business plugin, the inbox-manager skill hands four kinds of email to the `ap-processor` skill: a vendor bill, an invoice, a statement, or a receipt over the owner's threshold. Once it has the item, `ap-processor` does the following:

- It extracts the line items.
- It codes them.
- It stages the entry.
- It proposes a payment run for separate approval.

The payment run is only a proposal, so Luis approves it as its own step. Each item handed to `ap-processor` also gets a line in his digest, the triage summary from inbox-manager, so he can see where the bill went.